# Choosing how to turn Inference hooks off

Claude Enterprise organizations use Inference hooks to hold prompts, tool calls and (in beta) files for a verdict from their own AI security server. Two switches stop the checks, and they differ in what stays reachable.

| | **Enforce verdicts** off | **Allow for your organization** off |
| --- | --- | --- |
| Location | Inference hooks settings page | **Data and privacy** settings |
| Checks | All stop within about a minute; in-flight requests complete under the old setting | All stop |
| Settings page | Stays available | Unavailable until the switch is on again |
| Endpoint configuration, custom headers, signing secret | Kept | Kept |

**Pausing to work on the server:** turn **Enforce verdicts** off. Nothing more goes to the server once the change takes hold, and you can still edit settings. Remember to turn it on again afterward. The circuit breaker, which stops enforcement after sustained server failures, has an automatic recovery, but that applies only to trips. Enforcement that you disabled yourself stays off until you enable it.

**Withdrawing the feature from the organization:** turn **Allow for your organization** off. Returning later takes two steps. Switching it back on forces **Enforce verdicts** off and clears a tripped circuit breaker, so nothing is inspected until you also turn **Enforce verdicts** on.

**Recovering from a trip:** neither off switch is needed. Fix the server, then turn **Enforce verdicts** back on, which resets the breaker.